**Do retries after a refusal get looser validation?**

*The first Claude model validated my request before declining it. Won't the fallback model just take the same body?*

Not necessarily. A retry that you send yourself is validated by the fallback model exactly like any other request, so each model-dependent field needs a look.

Set `model` to the fallback model's ID on your platform. Choose a value for `output_config.effort` from the fallback model's own effort levels. Include async tools only when the fallback model supports them.

Forced tool use shows how models differ: Claude Haiku 5.5 accepts it, while Claude Sonnet 5.5 rejects it. A body that was valid for the first would fail on the second. If you're redeeming fallback credit, change only what the fields-that-must-match rules allow.